**Question:** I'm writing a wrapper around the Claude API and need to know every option on the `web_search_20260318` tool. What should my config object support?

**Answer:** Beyond `type: "web_search_20260318"` and `name: "web_search"`, the tool definition in the beta Messages API accepts nine optional fields: `allowed_callers`, `allowed_domains`, `blocked_domains`, `cache_control`, `defer_loading`, `max_uses`, `response_inclusion`, `strict` and `user_location`.

For typing, `allowed_domains` and `blocked_domains` are arrays of strings or null, `max_uses` is a number or null, `defer_loading` and `strict` are booleans, and `response_inclusion` is `"full"` or `"excluded"`.

```json
{
  "type": "web_search_20260318",
  "name": "web_search",
  "allowed_domains": ["example.com"],
  "max_uses": 5,
  "response_inclusion": "full"
}
```

The `response_inclusion` field is the one that `web_search_20260209` does not accept.